**I assumed any participant in my Windows Zoom Meeting SDK app could call `AddVideoToOrder()` and rearrange the gallery for everyone. Is that how it works?**

No, for two reasons. According to the Zoom plugin's guide to advanced video features in the Windows Meeting SDK, only the host or a co-host can set the video order for all participants. In addition, `ISetVideoOrderHelper`, the helper that arranges gallery view, uses a transaction pattern, and `SetVideoOrderTransactionBegin()` must be called before any users are added. The guide's sequence is begin, add, commit:

```cpp
SDKError err = orderHelper->SetVideoOrderTransactionBegin();
if (err != SDKERR_SUCCESS) return;
orderHelper->AddVideoToOrder(hostUserId, 0);
err = orderHelper->SetVideoOrderTransactionCommit();
```

Beginning the transaction also clears any order that was prepared earlier.